Being legacy doesn't always mean reaching further back in Claude's reporting APIs. The Admin API's legacy reports for Console organizations have no date floor, but their Claude Enterprise counterparts do: nothing before 2026-01-01, nothing beyond 456 days, and the same 4-to-24-hour delay as the beta Usage and Cost Analytics endpoints. An Enterprise admin after 2025 history or same-day numbers gains nothing from `usage_report`, `cost_report`, `user_usage_report` or `user_cost_report` under `/v1/organizations/analytics/`.